Plugging your own source of access tokens into an SDK client for Claude Models on Google Cloud (Anthropic managed) happens at client creation, under a name that depends on the language. A Java codebase calls `.bearerTokenSupplier()`, while a TypeScript one passes `bearerTokenProvider`. PHP uses `tokenProvider`, Go uses `TokenSource`, C# uses `GoogleCloudClientOptions.TokenProvider`, and Rust uses `Auth::token_provider()`. All of these correspond to the option named `token_provider`, which the client checks ahead of a Google credentials object and Application Default Credentials.